**What consumes CPU and memory on self-hosted Claude Code infrastructure**

Builds, test suites, package installs and MCP servers, together with the Claude Code process that starts them, are where the load in a Claude Code self-hosted environment comes from. That bundle is one session. An operator choosing a container or host size should therefore budget for the sessions that will run there. The component that doesn't set the size is the runner, the process that polls for work, prepares checkouts, runs lifecycle hooks, and starts and supervises sessions. Self-hosted environments are a public beta feature for Team and Enterprise plans.